**I called the Compliance API with an Admin API key and expected `admin_api_key_actor` in the Activity Feed. I got `api_actor` instead. Is that a bug?**

That is the intended behavior. `api_actor` marks a request to the Claude API or the Compliance API made with a customer-issued API key. Compliance API calls get this actor type whichever key you use, a Compliance Access Key or an Admin API key. Its fields are `api_key_id`, `ip_address` and `user_agent`.

`admin_api_key_actor` covers a different job: an organization admin using an Admin API key to manage users, invites, workspaces or API keys. It carries `admin_api_key_id`, `ip_address` and `user_agent`. Note that the key identifier has a different field name in each type.